"API Provider" is one part of the bug report template in the GitHub repository anthropics/claude-code-action. It offers three bracketed options:

```
**API Provider**

[ ] Anthropic First-Party API (default)
[ ] AWS Bedrock
[ ] GCP Vertex
```

Only the first, Anthropic First-Party API, carries the "(default)" marking. AWS Bedrock and GCP Vertex follow it as the two other choices in `.github/ISSUE_TEMPLATE/bug_report.md`.